The Embat plugin is presented in its Claude marketplace listing as a link between a treasury management system and a user's work with AI. The listing puts it this way: "Make your treasury management system a native part of your AI workflow, without leaving the conversation." The user asks about cash, debt, payments, or accounting inside Claude.